**`ClaudeAgentOptions(env=...)` in the Python Agent SDK**

`ClaudeAgentOptions(env=...)` sets environment variables for the Claude Code process that the Python Agent SDK spawns, merging them on top of the inherited environment. Variables for an LLM gateway (an organization's proxy to the model provider) that are set in the parent process carry through without spreading. You can also pass them explicitly:

```python
options = ClaudeAgentOptions(
    env={
        "ANTHROPIC_BASE_URL": "https://llm-gateway.example.com",
        "ANTHROPIC_AUTH_TOKEN": os.environ["GATEWAY_KEY"],
    }
)
```

The TypeScript Agent SDK behaves differently: its `options.env` replaces the environment entirely.